**A tunnel created in a team workspace**

Consider a team that creates its MCP tunnel (research preview on Claude Platform) in its own workspace instead of the organization's default, with programmatic access enabled. The Tunnels API decides what the in-network tunnel stack may do by checking which workspaces the federation rule's service account belongs to, so the team adds that service account to its workspace. At deployment it also tells the stack which workspace to use, through `ANTHROPIC_WORKSPACE_ID` with Docker Compose or `api.wif.workspaceId` with Helm.